**What does the `eval-audit-and-sweep` skill actually output when it runs on tau2-bench?**

It ends with three comparison plots: pass rate vs output tokens, pass rate vs cost, and pass rate vs latency. To get there, the skill from Anthropic's "Picking the Right Model" workshop at Code with Claude builds the full model x thinking x effort grid, where thinking means extended thinking and effort is another inference parameter. It then runs that grid across multiple trials. Pass rate comes from tau2-bench's scoring: an agent talks to a simulated user, calls domain tools, and is marked pass or fail on whether the final database state matches the goal. The workshop's goal for the sweep is finding the best quality-per-dollar and quality-per-second configuration.